**Just added the Human Resources plugin to Claude. What do I type to explain a policy or get a new hire's checklist?**

The plugin includes a skill for each of those jobs. A skill is a saved set of instructions for one task, and you run it in any chat by typing `/` and its name.

- `/policy-lookup` finds company policies and explains them in plain language.
- `/onboarding` generates an onboarding checklist and a first-week plan for a new hire.

Use the first when you need a policy found and explained, and the second when someone is about to join. If your team does either task its own way, you can customize the plugin so that its skills follow your process.